Will it go and fetch the numbers by itself? Mei, who maintains the website of a community theatre, asks this while planning an afternoon of work on how the site appears in Google's AI answers. She needs to know whether to gather her reports first.

The listing for the Automations.app AEO & AI Overview Optimizer plugin in the Claude plugin marketplace answers it in one line: "Written guidance only; no built-in network client or telemetry." According to that statement, the plugin's 16 Agent Skills are guidance in written form, and the plugin includes no network client of its own. Several skill descriptions fit this: `aio-answer-first-rewrite` works on a supplied page section, `aio-attribution-verification` audits a captured statement, and `aio-insights-query-opportunity` uses supplied query groups. Mei therefore collects that material beforehand so she can supply it.